**Q: Zocks for Claude: how many tools, and how are they organized?**

The Zocks listing in the Claude marketplace names eight tools. Their names begin with one of three prefixes, which sorts them into groups. Two start with `contacts`, three start with `meetings`, and three start with `ai_results`. Zocks connects Claude to financial advisors' client data, and the full set of tool names is:

```
contacts_search_contacts
contacts_get_contact_details
meetings_list_past_sessions
meetings_list_upcoming_sessions
meetings_get_transcript
ai_results_list_results
ai_results_get_ai_result
ai_results_get_agent_result
```